# Code review: a Python reader for Claude Data dashboard downloads

This Python code handles the response from the Claude Compliance API's Download Code Artifact Content endpoint for a Claude Data dashboard (`claude_dashboards`), requested with `multi_file_format=zip`. Such an archive holds the dashboard's content in `files/_data.jsonl`, one JSON object per line.

```python
def content_url(artifact_id):
    return ("https://api.anthropic.com/v1/compliance/apps/code/artifacts/"
            f"{artifact_id}/content?multi_file_format=zip")

def open_archive(body):
    return zipfile.ZipFile(io.BytesIO(body))

def read_line(line):
    obj = json.loads(line)
    if obj["type"] not in ("record", "end"):
        raise ValueError("unexpected type")
    return obj
```

**`content_url` is correct.** The route needs exactly one path value, `artifact_id`, a string. Callers must pass the tagged ID, for example `cart_abc123`.

**`open_archive` assumes too much.** A dashboard is neither a Claude Doc nor a Claude Sheet. For such Artifacts, `multi_file_format=zip` yields an archive with a `files.json` index when the latest version has more than one file, and otherwise a single file can come back. Inspect the file name in `Content-Disposition` first.

**`read_line` is too strict.** Unknown types and fields should be ignored. The format of a `record` line's `collection`, `key` and `data` is specific to the app and can change without notice, so downstream code should not depend on a fixed shape either.

```python
def open_archive(body, content_disposition):
    if not content_disposition.endswith(".zip"):
        return None  # single file
    return zipfile.ZipFile(io.BytesIO(body))

def read_line(line):
    obj = json.loads(line)
    if obj["type"] not in ("record", "end"):
        return None  # unknown type
    return obj
```

One follow-up remains. `files.json` is written last, so an archive that cannot be opened or lacks that index in its top-level folder should be reported as incomplete.